`sc.pl.dotplot` is the scanpy plot that the totalVI CITE-seq reference in the scvi-tools skill of Anthropic's Bio-Research plugin uses to show differentially expressed genes by cluster. Its gene list is the first 20 entries in the index of `de_sig`, the table of genes that passed the significance filter. Cells are grouped by their `leiden` cluster, and values come from the `totalVI_normalized` layer, which holds totalVI's normalized RNA expression.

```python
sc.pl.dotplot(
    adata,
    var_names=de_sig.index[:20].tolist(),
    groupby="leiden",
    layer="totalVI_normalized"
)
```